**SEP-2575's objections to the MCP initialization handshake**

SEP-2575, the Model Context Protocol (MCP) proposal "Make MCP Stateless" created 2025-06-18, raises two objections to the initialization handshake that clients and servers were required to perform. First, the handshake enforces state that is expected to persist through all later communication between client and server. Second, it bundles several negotiations into a single initialization phase, which implies a link between them, particularly between exchanging capabilities and a mandatory connection lifecycle. The SEP has Final status and stands as a historical record; the current MCP specification is the authority on requirements.